Nearly two-thirds of attendees at Anthropic's small business workshops wanted hands-on help implementing AI once the workshop was over. Across 635 exit surveys, the guided build session ranked as the most-cited highlight, and more of that session was what people asked for most. These figures, reported by Lina Ochman, Anthropic's Head of U.S. SMB, in September 2026, come from the Claude SMB Tour, where owners opened their laptops and automated something real in their business.